An IT administrator at a publishing house, Hannah, has been asked which service accounts can be found in the editorial workspace. She knows the request to make but has no credential that it will take, and she wonders where one comes from.

The request is the Claude API's beta List Service Account Workspace Members endpoint, `GET /v1/organizations/workspaces/{workspace_id}/service_accounts`. It needs an OAuth access token with the `org:admin` scope, and there are two ways to obtain one. The first is a login command that asks for that scope:

```bash
ant auth login --scope org:admin
```

The second is a workload identity federation (WIF) rule. A token from either route goes in the `Authorization: Bearer` header. An Admin API key is not a third option, since this endpoint does not accept it.